The Cloudinary Asset Management MCP Server manages folders with three tools: `create-folder`, `move-folder` and `delete-folder`. It also manages relations between assets (the images, videos and files held in Cloudinary) with two tools, `create-asset-relations` and `delete-asset-relations`. All five names appear in the tool list on the server's Claude marketplace page, whose description counts organizing among the server's uses.